A controls technician uploads the morning's sensor export after a press stops in the afternoon. The file ends a few hours before the stoppage, and she has not noticed. She asks what the data says about the failure.

Under the breakdown-diagnosis skill in Anthropic's Claude for Manufacturing plugin, Claude is told to verify that the sensor window, the period of readings pulled from before the failure, actually covers the event. If it does not, Claude is to say so and not reason from adjacent data as if it were the event. In her case the morning readings are adjacent data, so the skill's instruction is to report the gap rather than treat those readings as a record of the stoppage. The skill is built to run usefully even with no sensor data, drawing on maintenance history, photos and the manual.